**Q: I run Claude in auto mode and don't mind waiting less. Surely the QuickDesign segment 1 check gets skipped there?**

It doesn't. The QuickDesign CLI skill (`quickdesign`, anthropics/claude-plugins-community) states that the approval gate after segment 1 of a multi-segment video does not compress in auto mode, because the spend multiplier from segment 1 to the rest is the same however patient the user is. Its worked example: a 4-segment plan at roughly 250 credits per segment comes to about 1,000 credits. If segment 1 is broken and Claude automatically fanned out the remaining segments from it, about 750 credits would be burned needlessly, since the later segments reuse segment 1's audio and carry over its defects.